**IP allowlist: check your addresses first**

An IP allowlist applies to your whole organization and is set up by an organization admin. For teams securing Claude Managed Agents (beta) it is optional, and it comes with a warning: addresses left off the list can be locked out. It is worth considering when two things are true together. You use the first-party Claude API, and your organization's requests come from fixed public IP addresses that you control.